**The `lin_api_` prefix**

`lin_api_` is the prefix at the start of the Linear personal API key that Claude Tag's Linear connector takes as its credential. The key is created in Linear, from a dedicated seat for Claude, and goes into the connect form's "Claude's API key" field. The prefix offers a quick way to recognize the right value when setting up the connector.